A home-inspection company turns field notes into long written reports through the Claude API. Inspectors want the reports sooner, but the owner refuses to switch to a smaller model because the current one catches the details that matter, and she is willing to pay more per report.

Fast mode fits this case. It is controlled by the `speed` field on a request, and it runs the same model, so the faster output is paid for in dollars and no capability is given up. Among the latency tradeoffs on the Claude API (fast mode, effort, model choice, turning thinking off, limits on the longest task), it comes first for that reason. Before enabling it, the developer reads the Fast Mode documentation for availability, pricing and limits, then measures it on the company's own reports.